Regard whatever `/claude-security:attack-surface-analysis` reports or patches as untested until your own checks confirm it. To review the output of this Claude Security plugin command, go to the folder in which you launched Claude Code and open the timestamped directory. The report there is `CLAUDE-SECURITY-<timestamp>/CLAUDE-SECURITY-RESULTS.md`, and any patches that were produced are described next to it in `attack-surface-patches/PATCHES.md`.